Priya has just joined a logistics startup and inherited a repository that nobody has had time to explain. Her first plan was to open files one by one and paste the interesting ones into a chat window. Claude Code, run from the terminal, removes that copying step. She changes into the project directory, runs `claude`, and types an ordinary question:

```text
what does this project do?
```

Claude Code analyzes the project's files and replies with a summary. From there Priya can narrow in with prompts like "what technologies does this project use?", "where is the main entry point?" or "explain the folder structure". She never has to choose which files to supply, because Claude Code reads project files as it needs them and requires no manually added context.